**Debug logging for Claude Code plugin hooks**

Debug logging is the tool for checking a hook in a Claude Code plugin, whose hook configuration lives in `hooks/hooks.json`. The procedure has three steps. Turn debug logging on, cause the event that the hook matches, and then read the debug log. A `PostToolUse` hook, for example, can be triggered by asking Claude to edit a file in the session.